`docker compose up -d cloudflared` restarts cloudflared and is the last step of a manual token rotation for Claude Platform MCP tunnels (research preview) on Docker Compose. Without programmatic access, you first click **Rotate token** on the tunnel detail page in the Claude Console, then update `TUNNEL_TOKEN` on each host:

```bash
export TUNNEL_TOKEN='eyJ...'
docker compose up -d cloudflared
```

The click invalidates the current token immediately. Until every host has been updated and restarted, a host whose cloudflared restarts through a crash or reboot cannot reconnect, so work through the hosts promptly.